# Decision guide: personal or administrator-deployed `sshHostCommands` entries

Claude Desktop's `sshHostCommands` entries each run a command that creates a remote machine for Claude Code SSH sessions. Who owns an entry affects how it is tested, restricted, and retired.

**You want to test an entry before anyone else gets it.** Add it to your own `~/.claude/settings.json` (`%USERPROFILE%\.claude\settings.json` on Windows). On macOS or Linux, with `acme-dev create` standing for your tool and `startDirectory` naming the folder that Desktop selects on each new machine:

```json
{"sshHostCommands": [{"id": "devbox", "name": "Dev box", "command": "acme-dev create", "startDirectory": "~/project"}]}
```

**You administer the team and want only your entries to run.** Turn off users' own entries with this managed setting, or add `"hooks"` to the array if the key is already set:

```json
{"strictPluginOnlyCustomization": ["hooks"]}
```

Weigh the side effect first: depending on your other managed sources, it can also stop Claude Code hooks defined in user, project, and local settings.

**A user wants to stop using the machine they made most recently.** Desktop holds on to an entry's newest machine as that entry's SSH connection, so there are two options. The user can create another machine, or the entry can be removed. For an entry that an administrator deployed, the user asks that administrator to remove it.

**You plan to remove an entry or change its `id`.** Neither change clears the sessions on the machines it made. They remain, and Desktop can still connect to those machines. Ask every user to archive their own sessions before your tool deletes the machines.